**Sending several messages to one session from TypeScript**

To deliver more than one message to a single Claude Agent SDK session in TypeScript, an application needs a prompt that produces messages over time. It writes a function that yields a user message, pauses until the user has something further to say, and then yields again. That function is an async generator of `SDKUserMessage` objects, and calling it supplies the `prompt` option of `query()`. With a generator declared as `async function* messages(): AsyncGenerator<SDKUserMessage>`, the call is:

```typescript
query({ prompt: messages() })
```